**Test plan: fixtures for a Python parser of thinking-block reports**

A client that sends the beta header `thinking-binding-controls-2026-08-01` to the Claude Messages API receives `input_transformations`, which lists the replayed `thinking` blocks that failed preserved-thinking checks on models such as Claude Fable 5.2. The function under test works on the parsed JSON array:

```python
TYPES = {"thinking_dropped", "thinking_mismatch_allowed"}
REASONS = {"prefix_binding_mismatch", "model_binding_mismatch",
           "organization_binding_mismatch"}

def known(entries):
    return [e for e in entries
            if e.get("type") in TYPES and e.get("reason") in REASONS]
```

**Fixture 1, empty array.** `known([])` returns `[]`, which the caller records as no block dropped and none failed.

**Fixture 2, three entries.** Expect three affected blocks, since the API writes one entry per block. Resolve a `path` such as `messages.7.content.0` against the `messages` array in the form that was sent.

**Fixture 3, one entry per reason.** Only `prefix_binding_mismatch` opens a ticket about changed history. `model_binding_mismatch` means that the conversation moved to a model unable to read the block, which is no defect in the client. `organization_binding_mismatch` marks a Claude Fable 5.2, Claude Mythos 5.2, Opus 5.6, Sonnet 5.5+ or Claude Haiku 5.5 block sent by another account.

**Fixture 4, unfamiliar values.** An entry with an unknown `type` or `reason` is skipped without an exception, because later checks add values. For comparison, the replay script `drop_block_probe.py` flags a reason outside these three as `WARN`.

**Fixture 5, streamed input.** The caller takes the array from the `message` object in `message_start`. A final `message_delta` without the array is normal; that event repeats it only after a mid-stream server-side model fallback, so include one such stream as a separate case.